Forecast models at a weather startup compile and run on the company's own cluster, where years of scripts are already set up. The team wants an agent on Claude Managed Agents to launch test runs, but it would prefer that the agent's commands execute on its own machines.

Self-hosted sandboxes fit this case. They became available for Claude Managed Agents on May 19, 2026, as an alternative to running tool execution in Anthropic's infrastructure. A sandbox is the environment where the agent's tool calls are carried out, and the self-hosted kind is run by the customer.

The startup may also buy Claude through AWS. Claude Platform on AWS, which provides the Claude API with AWS billing and IAM authentication, gained self-hosted sandboxes ten days later, on May 29, 2026.